**Finding participants, keeping them, and limiting daily habits**

Flexible scheduling, regular contact, a lighter participant burden and reimbursement for time and travel are ways a trial keeps people enrolled; referrals, advertisements, registries and clinic populations are ways it finds them, using materials the IRB (institutional review board) must approve. Claude pairs these with an enrollment rate target and period in Section 5.5, Strategies for Recruitment and Retention. Any limits on diet or activity, and a pointer to the contraception rules in the inclusion criteria, go in Section 5.3, Lifestyle Considerations. Both subsections are outlined in the clinical-trial-protocol skill in Anthropic's GitHub repository anthropics/healthcare.